**Q: One of my tools takes a long time to finish. Can I have Claude carry on with other work in the meantime while still using the SDK tool runner?**

No. What you're describing is async tools, a Messages API feature that lets Claude keep working while a slow tool runs, and the tool runner doesn't support it. The tool runner is the beta helper in the Claude SDKs that executes the tools Claude calls and returns their results for you, and in that loop Claude waits until each result arrives. If you want async tools, drop the runner for this workflow and write the tool loop yourself: your code sends the requests, runs the tools and passes back the results.